**Which SDK version the financial Skills notebook needs**

Version 2.0.0 is the minimum Anthropic SDK release for running the Claude Cookbook's Python examples that build financial dashboards, portfolio analytics and reports with Claude's Excel, PowerPoint and PDF skills. Running `pip install -r requirements.txt` installs it. Two more conditions apply alongside the version: the virtual environment has to be active, and the Anthropic API key has to be configured. These are the stated requirements of the notebook "Claude Skills for financial applications", dated October 15, 2025.